A data analyst's reporting agent delegates slow spreadsheet audits to helper agents running in the background. She hesitates to shorten any timeout because she fears a long but healthy audit would be killed, or that half-finished work would vanish.

The subagent stall watchdog in Claude Code, set through `CLAUDE_ASYNC_AGENT_STALL_TIMEOUT_MS`, measures silence and not total running time: its timer resets on every stream event. If the timer does run out, Claude Code aborts the subagent and reports the stall to the parent. For a background subagent it additionally marks the task as failed and attaches any partial result.

In the Python Agent SDK she passes the value in milliseconds:

```python
from claude_agent_sdk import ClaudeAgentOptions

options = ClaudeAgentOptions(
    env={"CLAUDE_ASYNC_AGENT_STALL_TIMEOUT_MS": "120000"},
)
```